Sometimes the API sends no response headers at all for a streaming request. On connections where Claude Code's first-byte deadline runs, reaching that deadline makes Claude Code abort and send the request again, within its retry budget, the allowance of automatic retries. If a re-sent request also hits the deadline, the turn finishes with "No response from API". To have Claude Code continue re-sending within the budget instead of stopping there, set `CLAUDE_CODE_RETRY_WATCHDOG`.